**`thinking.display`, `model`, and other parameters outside the prefix**

`thinking.display`, `model`, `effort`, `max_tokens`, `tool_choice`, `metadata`, and other request parameters can differ between turns without counting as a change for the prefix check. That check runs on the Claude API and some cloud platforms for models with preserved thinking, such as Claude Mythos 5.2, and tests whether the content before a thinking block is what it was when Claude produced the block. Only `system`, `tools`, and messages are compared, so these parameters lie outside it.